An office manager at a small architecture practice keeps a list of the tools that staff add to Claude. A colleague wants one that makes logos and badges as PNG, PDF or EPS files, and the manager has two blanks to fill in: what comes with it, and what address it connects to.

The tool is SVG Logo & Icon Maker, and its Claude marketplace listing names two components under "What's included". The first is Pagespool for Inkscape, which connects to `api.pagespool.com`. The second is `svg-export`, which is meant for use before drawing or converting an SVG that has to become a PNG, PDF or EPS file. The manager can therefore record two parts, Pagespool for Inkscape and `svg-export`, and enter `api.pagespool.com` as the address, noting that it belongs to the Pagespool for Inkscape entry.